**Scaling AI Beyond the Pilot in Life Sciences**

Anthropic's Enterprise AI Transformation Guide for Life Sciences devotes its third step, "Scale impact," to what happens after AI pilots succeed. The guide holds that the move from successful pilots to organization-wide adoption depends on three things. The first is structured training that builds real capability. The second is centers of excellence that include scientific domain experts. The third is governance that scales with adoption while protecting patient safety and compliance.

On training, Anthropic's advice is to turn pilots into a launchpad for AI upskilling, meaning the development of AI skills among staff. The audience for that effort is wide: according to the guide, scaling success requires deep AI capability in every role, from the C-suite to bench scientists. The guide also takes a position on how training should be regarded. It asks organizations to treat training "not as compliance modules" but as an investment in their people's ability to deliver better science with less administrative drag.

Centers of excellence, the second requirement, are specialized teams dedicated to sustaining and expanding AI capability. The guide assigns them three kinds of work. They develop best practices across functions, they provide technical support and troubleshooting, and they systematically test new use cases. Capability is the common thread between the first two requirements: training builds it across roles, and the centers of excellence are the teams charged with sustaining and expanding it.